Code that reports progress on a Claude Managed Agents session stopped by its spend cap should not assume the agent has said anything. When the cap fires during research, there may be tool activity but zero `agent.message` events; Anthropic's cookbook run counted 11 `agent.tool_use` events with no message at all. Guard the message lookup, then, when reading the log through the Python SDK's `client.beta.sessions.events.list` under the `managed-agents-2026-04-01` beta:

```python
log = list(client.beta.sessions.events.list(
    session.id, limit=1000, betas=["managed-agents-2026-04-01"]))
print(sum(ev.type == "agent.tool_use" for ev in log))
messages = [ev for ev in log if ev.type == "agent.message"]
if messages:
    print("".join(b.text for b in messages[-1].content if b.type == "text"))
```